Several minutes can pass between the start of a risk detection check and its results in self-hosted Claude Managed Agents. When the check of agent sessions finishes, the console's **Risk detection** page gives each risk and agent one row and puts high risk first. Until that point, the status you see on the page reads **Check running**.